**Reading the work item from standard input**

Standard input is where a Claude Managed Agents (beta) spawn script, the Bash script that launches a self-hosted sandbox per session, receives the work item claimed by the `ant` CLI poller. The item is JSON and can carry a `secret` that the worker in the sandbox authenticates with. Parsing is done by `jq`, so the host running the poller must have it installed. The script captures the field with `ANTHROPIC_WORK_SECRET="$(jq -r '.secret // empty')"` and follows that line with `export ANTHROPIC_WORK_SECRET`.